**Controlling which sites' text a search brings to an agent**

Web search results contain page text, and an agent on Claude Managed Agents (beta) reads it. Restricting results to sites whose accuracy you trust therefore narrows what a search puts in front of the agent. The restriction covers results only, and the query itself still goes to the search provider whatever sites are listed. To apply it, put the trusted sites in `allowed_domains` on the `web_search` tool.